**What does the Owner do when a live proxy may be using a CA with no recorded fingerprint?**

*I'm the Owner checking our Claude Enterprise MCP tunnel. A CA replacement never finished, a running proxy might still serve the old certificate authority, and the engineer has no fingerprint for it. Should I revoke whichever certificate looks odd?*

Leave all the certificates alone. Your situation meets the three conditions for an unrecorded CA: a qualifying case (the unfinished replacement), a running proxy that might serve the CA, and no record of the fingerprint. When all three are met, you revoke no certificate on that tunnel, and you contact your Anthropic account team. The token review still goes ahead, so check each token on the tunnel as usual.